# Pre-launch test plan for Claude Sonnet 5.6

Run these checks in staging before you send production traffic to `claude-sonnet-5-6`. Each one states what to inspect and what a failure looks like.

**Test 1: MCP server names.** If you use the MCP connector, send Claude Sonnet 5.6 one request listing every server whose name is unusual. A name fails with a 400 error when it is empty, is too long, or holds an unsupported character, and the error text gives the limits. `localhost:8080` fails on its colon. Short names limited to ASCII letters, digits, hyphens, and underscores can skip this test.

**Test 2: Advisor model.** For the advisor tool (beta), compare the configured advisor with the accepted list:

* Claude Sonnet 5.6
* Claude Opus 5, 5.5, 5.6
* Claude Fable 5, 5.1, 5.2
* Claude Mythos 5, 5.1, 5.2

A model outside it, such as Claude Sonnet 5.5, yields a 400 error.

**Test 3: Batch results.** Successful creation of a batch says nothing about output size. Assert that each request's `max_tokens` is 128,000 or lower, then look for `errored` results. The `output-300k-2026-03-24` beta header leaves Claude Sonnet 5.6's output limit unchanged, so longer output has to be split across requests.

**Test 4: Stop reasons.** For code written against Claude Sonnet 4, pass the value `model_context_window_exceeded` to your stop-reason handler and confirm that a branch exists for it. Claude Sonnet 5.6 returns it when a response fills the context window.

**Test 5: Endpoint type.** On Claude Models on Google Cloud (Google managed), confirm that the client points to a global or multi-region endpoint. A regional one doesn't serve Claude Sonnet 5.6.